**Schemes and credentials in a Claude Desktop preview address**

Only `http` and `https` addresses can be configured as the preview target in the Code tab of Claude Desktop, and login credentials can't be embedded in them. An address that carries a username or a password isn't allowed, and neither is one with any other scheme. These limits govern the `url` field of a preview server entry in `.claude/launch.json`, where an address such as `https://localhost:8443` satisfies them.